A game studio uses Claude to write dialogue for shopkeeper characters. It has forty test scenes, scored by whichever writer is free, and the lead admits that "the inputs are fine but the grading is vibes." She wants to know whether to keep the set or start over.

For Claude apps, the `/claude-api build-eval` workflow ties reuse of an existing eval (test inputs, a runner and a grading method) to how far it is trusted after an audit. There are three outcomes:

- **Trusted by both the audit and the owner:** use it as the starting point and reuse its grading.
- **Partly trusted, with good inputs and weak grading:** keep the inputs and rebuild the grading.
- **Not trusted:** treat it as one source of inputs among several.

The studio falls in the middle case. Its forty scenes stay, and the scoring method is rebuilt.